**debug-zoom-integration (Zoom plugin skill)**

debug-zoom-integration is one of the skills in the partner-built Zoom plugin, found in the GitHub repository anthropics/knowledge-work-plugins at `partner-built/zoom-plugin/skills/debug-zoom-integration/SKILL.md`. The Zoom plugin is a Claude plugin for planning, building and debugging Zoom integrations. This skill covers the debugging end of that work: its job is to debug broken Zoom implementations quickly, and it applies once the user has already built something that is now failing.